During live matches, a sports-commentary app written in Python sees bursts of failed Claude API calls. The developer's handler treats them all as "busy" by looking for words in the error message. She would like to know when her own traffic is too high and when the API itself is overloaded.

The Python SDK makes this a comparison on the error type name, with no message matching. Catch `anthropic.APIStatusError`, which covers non-2xx HTTP responses, and check `e.type`, the API error type string:

```python
try:
    msg = client.messages.create(...)
except anthropic.APIStatusError as e:
    if e.type == "rate_limit_error":
        ...  # handle rate limiting
    elif e.type == "overloaded_error":
        ...  # handle overload
```

`"rate_limit_error"` is the 429, caused by too many requests or a monthly spend cap; it is retryable except in the spend-cap case. `"overloaded_error"` is the 529, which means the API is temporarily overloaded and the call is retryable.